**I figured I'd have to bake a GitHub token into the runner image for Claude Code's built-in `gh`. What does it actually need?**

You can skip the token. The built-in `gh`, which Claude Code v2.1.287 or later can provide on self-hosted runners that use Anthropic-managed git and lack the GitHub CLI, routes its REST requests through Anthropic-managed git. The GitHub credential is supplied on Anthropic's side, so the image doesn't have to carry a GitHub token for it. One thing you may need to add is `jq`: the `--jq` option works only when `jq` is installed in the image. Anthropic-managed git is the git proxy turned on with `--use-anthropic-git-proxy`, and self-hosted environments are in public beta on Team and Enterprise plans.